Delivery costs at a pet food distributor keep rising, and the transportation lead cannot say which warehouse serves the orders for which product in which town. He wants to see that path before he redraws any truck routes.

Two capabilities on Optilogic's Claude Marketplace listing match his problem. First, Optilogic says it can analyze demand at the SKU and location level and trace how that demand is served across the network. A SKU, or stock keeping unit, is one distinct product item. Second, it says it can answer strategic and tactical routing questions to drive cost savings and service level improvements. The demand trace covers his question about which sites serve which orders, and the routing capability covers the redraw. He uses it by adding Optilogic to Claude and authorizing access to his free or paid Optilogic account.